A Linux bot that joins Zoom meetings, auto-creates them, streams the transcript and tracks lifecycle events has several distinct needs. After `zoom-general` and `zoom-oauth` open the recommended skill chain, meeting provisioning falls to `zoom-rest-api` and runtime join/control to `zoom-meeting-sdk`. The live transcript/media stream is covered by `zoom-rtms`, and lifecycle notifications by `zoom-webhooks`, which comes last. This six-skill chain is the example route in the Query Routing Playbook of the partner-built Zoom plugin in Anthropic's knowledge-work-plugins repository.